**Decision guide: `AnthropicFullAccess` or your own IAM policy for EFS setup**

Setting up Enterprise Frontier Safeguards (EFS, in beta) on Claude Platform on AWS requires the IAM principal that you sign in with to have permission to set up storage. You can get that permission in two ways.

**Use `AnthropicFullAccess`** if you don't want to list the storage permission yourself. The policy includes it, along with both AWS STS actions that the principal needs: `sts:GetWebIdentityToken` and `sts:TagGetWebIdentityToken`.

**Write your own policy** if you prefer to name each action. You then take on three groups:

- Ten `aws-external-anthropic` actions, allowed on `Resource: "*"`. Six manage storage destinations: `RegisterAccountExternalStorage`, `ActivateAccountExternalStorage`, `GetAccountExternalStorage`, `ListAccountExternalStorages`, `UpdateAccountExternalStorage`, and `DeregisterAccountExternalStorage`. The other four are `GetAccountPrograms`, `GetAccountWorkspacePolicy`, `UpdateAccountWorkspacePolicy`, and `UpdateComplianceSettings`.
- Eight actions needed to add cloud resources and turn EFS on for a workspace: `AssumeConsole`, `CreateWorkspace`, `ListWorkspaces`, `GetWorkspace`, `UpdateWorkspace`, `RegisterKey`, `ListKeys`, and `GetKey`.
- The two STS actions, both of which must be granted.

Don't build the first group from the "IAM actions for Claude Platform on AWS" reference page alone. That page lists the eight actions in the second group, but the ten in the first group have to be allowed even if the page omits them.

One more question affects the permissions: will you attach a customer-managed key, meaning your own encryption key in AWS KMS? If so, you also need the KMS permissions for that key.